An office manager at a design firm wants a small internal tool that marks the most important Zoom chat channels and key contacts as favorites for people across the company account. Her developer needs to know which permission to request on the Zoom app.

The Zoom plugin for Claude, in the anthropics/knowledge-work-plugins repository, includes an oauth skill reference (`classic-scopes.md`) that lists Zoom's classic OAuth scopes, the named permissions that an app requests. The account-level one for this job is `chat_event:write:admin`, described as "Manage account's chat event info". It has exactly one associated API: Star or unstar a channel or contact user. The developer adds `chat_event:write:admin` to the app's scopes and calls that API. Sending or reading messages is not among its APIs.